An empty `limits` array in the reply to a workspace rate limit update isn't a failure. It means the Claude workspace no longer overrides anything on that group, because the reply lists only the overrides that remain after the change and omits any limiter type that was cleared. The same parsing code used for one item of the workspace list endpoint's `data` works here, as the shape is identical. This reply from the Rate Limits API's `POST /v1/organizations/workspaces/{workspace_id}/rate_limits/{rate_limit_id}` (Admin API) is the group's `workspace_rate_limit` entry.